**Checking the state of a submitted message batch**

A developer who wants a submitted batch's timestamps, status and progress gets them from one call in the Message Batches API. In the Claude Cookbook tutorial dated October 8, 2024, the returned object carries the time fields `created_at`, `ended_at`, `expires_at` and `cancel_initiated_at`. It also carries `processing_status`, `request_counts` and `results_url`, plus `id` and `type`. That call is `client.beta.messages.batches.retrieve()` in the Anthropic Python SDK's beta namespace, and the object's class is `BetaMessageBatch`.

```python
import anthropic

client = anthropic.Anthropic()

# batch_id is the ID returned when the batch was created
batch = client.beta.messages.batches.retrieve(batch_id)
print(f"Status: {batch.processing_status}")
print(f"Created: {batch.created_at}")
print(f"Ended: {batch.ended_at}")
print(f"Expires: {batch.expires_at}")
```